Museum visitors stand in front of a painting while an audio-guide app writes its commentary with Claude Opus 5 on the Claude API. The text arrives too slowly, and the developer has started cutting commentaries short to hide the wait.

Fast mode addresses the writing rate directly, with up to 2.5x higher output tokens per second from the same model at premium pricing. On Claude Opus 5 it is in research preview, so three things have to be in place:

1. Access, which the company requests from its account manager.
2. The beta header `fast-mode-2026-02-01` on each Messages API request.
3. The parameter `speed: "fast"` on the request, with model `claude-opus-5`.

Afterwards, `usage.speed` in the response reports `"fast"` or `"standard"`. The gain applies to output rate and not to time to first token, so the first word does not appear sooner.